**Q: Timestamps suddenly appeared on my messages in the Claude Code VS Code extension. How do I hide them?**

Use the setting named Claude Code: Show Message Timestamps, which turns them off. They appeared because Claude Code 2.1.290 changed the VS Code extension to show message timestamps by default.

If you use plugins, that release brought one more addition to the extension. From the Manage plugins dialog, you now have a way to review a plugin marketplace's install or update command and then run it.